**Q: Our team is split between building a workflow and building an agent on the Claude API. Is there one question that settles it?**

Ask how well you understand the task, because that is what the decision comes down to. If you can picture the exact steps Claude should go through, or your app's UX limits users to a set of tasks, build a workflow: a predetermined series of calls to Claude aimed at a specific problem. If you aren't sure exactly what task or task parameters Claude will receive, build an agent, which gives Claude a goal and tools and leaves it to figure out how to complete the goal.